`ANTHROPIC_BASE_URL` is an environment variable read by the Rust client in the Model Context Protocol (MCP) "Build an MCP client" tutorial. Setting it overrides the Anthropic API endpoint that the client's `request_model` helper posts to, so requests can go to a local stand-in instead of the real API. Without it, the client falls back to its `ANTHROPIC_API_BASE` constant.

```rust
let base_url =
    std::env::var("ANTHROPIC_BASE_URL").unwrap_or_else(|_| ANTHROPIC_API_BASE.to_string());
```